# Code review: runner flags for a two-host Claude Code self-hosted environment

The change below sets flags for two runners, the processes that execute cloud sessions in one Claude Code self-hosted environment (public beta on Team and Enterprise plans). Both restart on the same filesystem they used before.

```
# host-a
--base-dir /data/host-a --capacity 1 --repository-folder acme/api=/volumes/warm/api
# host-b
--base-dir /data/host-b --capacity 2 --repository-folder acme/api=/mnt/api
```

**Comment 1: per-host base directories and mixed capacity.** Should host-a die mid-session, the server requeues the session and host-b computes a checkout path from its own `--base-dir` and `--capacity`. The working directory moves, and absolute paths in the agent's earlier edits, tool calls and notes break. Remove the hostname and use identical values on all runners. Keep passing both flags explicitly so that no default is involved.

**Comment 2: the external clone.** `--repository-folder` takes the real path of a clone outside `--base-dir` and is used at `--capacity 1`, with the runner resetting tracked files per session. Each runner gets its own copy at one common path. Since this is a fixed fleet, also pre-lock each runner with `--lock-to-account`, or else start it on a fresh copy.

**Comment 3: growing session state.** These disks outlive the runner, so `<base-dir>/_sessions/` collects config directories with transcript copies, uploaded files and session directories. Later sessions on the disk run as the same user and can read them. Size the volume accordingly and add `--remove-session-state`. Its deletion at session end is best-effort: it's skipped if the runner is killed first, and it leaves the canonical clone and files elsewhere on the host, such as the temporary directory.

Suggested flags for both hosts, alongside the lock or fresh copy from comment 2:

```
--base-dir /workspace --capacity 1 --repository-folder acme/api=/volumes/warm/api --remove-session-state
```